Marisol, a wedding photographer, has used her Claude account on a studio desktop, two laptops and a phone, and she wants to be signed out of every one of them before a long trip. She opens the Claude app on her iPhone and searches the menus without success.

The control that she needs is on the web version of Claude. Signing out of a Claude account across all devices at once is done through Settings > Account, at claude.ai/settings/account. This option is not currently available in the Claude mobile apps for iOS or Android, which explains why she can't find it there. Marisol should visit claude.ai in a web browser, sign in, open the "Account" section of Settings, click "Log Out" and confirm. Her phone is signed out along with everything else.